**Is it OK to put our Enterprise Frontier Safeguards bucket in a shared AWS account, and can we see who deleted what?**

Weigh the sharing carefully. In the account that holds an Enterprise Frontier Safeguards (EFS) bucket, anyone able to create IAM roles, or holding broad S3 and KMS rights, can read transcripts, review files and file metadata. The same people can delete files and cut off Anthropic's access to the bucket.

For a record of deletes, turn on CloudTrail data events for this bucket. Every delete made by a role then produces an event naming that role and its source identity, the label Anthropic uses to state a session's job, such as `anthropic-efs-review-removal`. Lifecycle expiry is absent from those events, so files that age out on schedule won't appear there.